**Q: I've been writing my thesis in Overleaf, and I also have a talk coming up that needs Beamer slides. A friend said the `latex-to-pdf` part of the LaTeX to PDF plugin for Claude is meant for both of those. Was she right?**

She was. The Claude marketplace listing for the LaTeX to PDF plugin describes its `latex-to-pdf` component as being for use before writing or compiling LaTeX. One group of examples covers someone who wants a resume, CV, cover letter, paper, thesis, report or Beamer slides (slides written in LaTeX) as a PDF. Another covers someone who has a .tex file or an Overleaf project to compile. Your thesis and your slides both appear among those examples.